**When settings disagree about cross-machine message approval in Claude Code**

Conflicts over whether Claude Code should prompt before `SendMessage` crosses to another machine mostly resolve in favor of prompting. No `false` defeats a `true` that comes from user settings, `.claude/settings.local.json`, the `--settings` flag, or managed settings. Only the project file `.claude/settings.json` can lose: as of v2.1.361, its `true` yields to a `false` from `--settings`, from a local settings file untracked by git, or from managed settings, excluding the user-writable Windows HKCU registry. These rules apply to `isolatePeerMachines`, a key that user, project, local, and managed files all accept.